Claude Code offers two places to register a remote MCP (Model Context Protocol) server: your claude.ai account, where it is called a connector, and your Claude Code configuration. Choose the configuration, using `--transport http`, when the connector attempt halts with a note that connectors connect from Anthropic's servers. The exact wording to look for is `claude.ai connectors connect from Anthropic's servers`, and it comes from the command `claude mcp add --web`.